**Our cloud team owns all AWS deployments, and I own the Claude Console. How do we split the EFS bucket setup between us?**

The work divides cleanly. As an Organization Admin, open the **Connect storage** dialog for Enterprise Frontier Safeguards (EFS, in beta) customer-owned storage, enter the Amazon S3 bucket's details, and stop at **Create in AWS**. Send the setup file and its commands to the cloud team, who run them in AWS. When they tell you they've finished, click **Test setup** in the dialog to check the result. The person who fetches the file doesn't need to be the one who runs it. Keep a saved copy too, since the Claude Console doesn't show the file or commands after the test passes.